The status report from `/discord:configure`, a skill in Claude Code's Discord plugin, closes with a concrete next step chosen by the current state. If no token is set, the user is told to run the skill with a bot token. If a token is set, the policy is pairing and nobody is allowed yet, the user should DM the bot, which replies with a code to approve. If a token is set and someone is allowed, the message is "Ready. DM your bot to reach the assistant."

```
/discord:configure <token>
/discord:access pair <code>
```